**Q: I work with single-cell data and I'm curious whether Biomni can handle it. Has anyone actually found something new that way?**

Biomni, the Claude-powered biomedical agent from Stanford researchers, automates the joint analysis of large-scale scRNA-seq (single-cell RNA sequencing) and scATAC-seq (single-cell chromatin accessibility sequencing) data, with the goal of generating novel hypotheses. Anthropic's case study on Biomni reports a concrete finding from single-cell work: one team discovered novel transcription factors that regulate skeletal lineages. Transcription factors are proteins that control gene activity. The case study says this discovery emerged from Biomni's comprehensive analysis of massive single-cell datasets.